An agent loop collects the final output of a build that its tool had first reported with `status: "running"`. It sends that output to the Claude Messages API as a late result, meaning a `tool_result` that follows the async call's earlier result, but puts a screenshot ahead of it. The request is rejected whether the screenshot leads the same `user` message or occupies the `user` message just before, since consecutive `user` messages are merged. Text in either position has the same effect. The error's message includes `` `tool_result` blocks must come before other content ``.